**Q: Our lockfiles show `anthropic` at 2.25.0 in both a Python project and a Ruby project. Did somebody copy-paste that by mistake?**

Those entries are consistent with the real packages. Anthropic's Python SDK is `anthropic` on PyPI, its Ruby SDK is the `anthropic` gem on RubyGems, and the latest version of each is `2.25.0`. They are separate packages in separate registries, and each is shaped for its language. The Python SDK offers both sync and async clients and uses Pydantic models. The Ruby SDK comes with Sorbet types and streaming helpers. Both are general-purpose clients for the Claude Messages API, so the matching name and number in your two projects is nothing to fix.